**Briefing: the Anthropic and Asana webinar on AI agents**

"How Anthropic and Asana transform work at scale with AI agents" is a webinar that claude.com offers on demand. Its subject is the use of Claude-powered AI agents to transform work at scale. The session explains how AI agents address core enterprise use cases and gives guidance on where an organization should start.

*Who speaks.* Two speakers are featured, one from each company. Tony Chang is AI Studio Product Lead at Asana. Janak Sevak works in Applied AI at Anthropic.

*What Asana contributes.* Chang recounts how Asana moved from early AI experimentation to production-ready AI systems. That account runs from the company's first AI prototypes to AI Studio and its agentic workflows, a topic the webinar lists under the heading "From experimentation to scale."

*What Anthropic contributes.* Sevak follows Chang and presents patterns drawn from numerous customer implementations.

*A stated position.* Under the heading "Core value over feature chasing," the webinar argues that concentrating on the value of a core use case beats "AI for AI's sake."

*How it ends.* The session closes with a live Q&A in which both speakers take questions about implementing AI agents at scale.